OBF tokens are the tokens that the Zoom plugin's Linux transcription bot guide says a bot should use to join external Zoom meetings. They are obtained through the Zoom REST API and come with a condition: the owner must be present. Because of that requirement, the guide also tells developers to implement retry logic around the meeting join.